`config.txt` is the plain-text configuration file shown in the Meeting SDK Linux reference of the partner-built Zoom plugin (anthropics/knowledge-work-plugins). Each line has the form `key: "value"`. The `token` key holds a JWT (JSON Web Token), and the four raw-data switches are booleans written as quoted strings. The values below are sample data.

```
meeting_number: "1234567890"
token: "eyJhbGciOiJIUzI1NiIsInR5cCI6IkpXVCJ9..."
meeting_password: "abc123"
recording_token: ""
onBehalfOf_Token: ""
GetVideoRawData: "true"
GetAudioRawData: "true"
SendVideoRawData: "false"
SendAudioRawData: "false"
```